**f-string escaping in `bedrock_entrypoint.py`**

`bedrock_entrypoint.py` is the main orchestrator of Anthropic's archived `riv2025-long-horizon-coding-agent-demo`. The repository's CLAUDE.md carries a warning for anyone modifying this file: JSON braces inside Python f-strings must be double-escaped, written as `{{` and `}}`. CLAUDE.md notes that this escaping has been a cause of bugs in the SSM parameter instructions.